**Calling Set Plugin Installation Setting without a beta header**

No beta header is needed to write a Plugin's installation setting through the Plugins API in a Claude Enterprise organization, as long as the request carries `anthropic-version`. That version header is listed as optional, but it becomes mandatory once the beta header is absent. A curl call can supply it this way:

```bash
-H 'anthropic-version: 2026-10-21'
```

The optional beta header that Set Plugin Installation Setting also accepts is `anthropic-beta: ce-plugins-2026-09-01`.